**Do I put the tunnel edge's egress range into `upstream.allowed_ips`? Our MCP tunnel for Claude Platform clearly has to talk to it.**

That range belongs to a different hop. In MCP tunnels on Claude Platform (research preview), cloudflared makes the outbound connection to the tunnel edge, and the egress range in the tunnel's network requirements describes that link. Upstream IP validation, which `upstream.allowed_ips` configures, governs the connection from the proxy to your upstream MCP server. On that hop the proxy dials only RFC1918 private addresses by default, and only IPv4 is supported. Fill `allowed_ips` with the ranges where your MCP servers live, and handle the cloudflared-to-edge range separately as a question of outbound network access.